For searching research literature, Anthropic's Bio-Research plugin includes MCP servers for PubMed, bioRxiv and Consensus, while Google Scholar and Semantic Scholar appear as alternatives rather than included servers. All five fall under the plugin's Literature category, which its files in the anthropics/knowledge-work-plugins GitHub repository refer to with the placeholder `~~literature`, standing for the user's connected tool.